Several pitfalls can catch someone running the Sentry triage quickstart for Claude Managed Agents. The vault that holds the Sentry credential always sends `Authorization: Bearer`. `allow_mcp_servers` has to be told apart from `allowed_hosts`. Other topics are archive-to-reauthorize, the way a deployment pins an agent version, cron semantics around daylight saving time (DST), and auto-pause. These gotchas, together with a debugging table, are collected in the quickstart's `./skill.md` file.